To trace an incident back to its root cause, a postmortem can ask "why" five times. Question one concerns the symptom, questions two through five each ask why the previous cause occurred, and the fifth answer names the root cause. Follow-up work is then recorded in a four-column table listing each action, the person who owns it, a priority of P0, P1 or P2, and a due date. Both the 5 Whys chain and that table are parts of the postmortem template in the incident-response skill from Anthropic's Engineering plugin.